Stage lights in a community theatre can be reprogrammed by a function on the venue's own Java server. The lighting agent requests changes, and the current handler applies each one on arrival, even those that the stage manager was supposed to approve first.

In Claude Managed Agents, such a function is a custom tool: the client runs it and sends the result back. The request appears as an `agent.custom_tool_use` event, and the handler has to read that event's `evaluated_permission` before doing anything else. A value of `ask` means the call needs a confirmation before the tool is run. The fixed order is therefore to check the permission, confirm the `ask`, change the lights, and then send a `BetaManagedAgentsUserCustomToolResultEventParams` event with the outcome. A value of `deny` ends the matter earlier: the handler neither runs the tool nor answers the call.